On a Claude Managed Agents agent, `model` may be written in either of two forms. The short form is a bare model ID string. The long form is an object containing `id` and, optionally, `speed`, `effort` and `inference_geo`.

```json
{"model": "claude-opus-5-6"}
```

```json
{"model": {"id": "claude-opus-5-6", "effort": "high"}}
```

In the object, `speed` selects fast mode on a model that has it, `effort` sets the effort level, and `inference_geo` pins the geography that serves model requests. Setting `inference_geo` on a model that doesn't support geographic pinning returns a 400.